A tour operator's marketer has run only text search ads on Google so far. This season she wants to add video and banner campaigns, rethink how the account bids, and attach extra links to her ads. She is unsure whether a plugin with "search" in its name goes beyond search campaigns.

Within the Adspirer Search Ads plugin for Claude, the `adspirer-search-google-ads` skill creates and manages Google Ads campaigns through Adspirer, and it lists five campaign types: Search, Performance Max, Demand Gen, YouTube and Display. YouTube and Display match her video and banner plans. The skill's description also says to use it for Google Ads keywords, search terms, quality score, bid strategies and sitelinks, so her bidding question and her extra links are covered by the same skill.